# Design note: what carries over between Claude Code cloud sessions

Our project uses Claude Code cloud sessions in an Anthropic-hosted cloud environment and needs PostgreSQL, Redis, a Docker Compose stack, and a few extra packages. This note records where each piece of setup goes, based on what persists.

**Extra packages go in the setup script.** The environment's setup script, a Bash script that runs before Claude Code launches, is the place for anything that isn't pre-installed. Claude can install a package mid-session on request, which suits one-off needs, but other sessions won't have it.

**Slow images go in the setup script too.** Our images are large, so the script includes `docker compose pull` (or `docker compose build`). The environment cache, a filesystem snapshot that later sessions start from, keeps them on disk.

**Processes are started per session.** Only files are cached, never running processes. Claude therefore brings the containers up anew in each session. PostgreSQL and Redis need no install, but they aren't running by default, so our prompts ask Claude to start them, and it runs:

```bash
service postgresql start
service redis-server start
```

**Idle sessions are temporary.** A few minutes without activity cause the session's VM to pause with its files saved. A paused VM can be reclaimed later, so we don't treat it as long-term storage. One organizational setting also matters: if the organization turned off personal environments, a paused VM in a personal environment can't restart.